Multi-stage verification is the validation step that Claude Security applies to every finding. During this process, Claude critically reviews its own findings before they are surfaced to the team. The result is fewer false positives and less noise among the reported vulnerabilities. Claude Security, the codebase vulnerability scanning capability built into Claude, is in beta for users on Enterprise plans.